**Automated fire risk assessment with Claude's vision**

Automated fire risk assessment is a practical application of Claude's vision capabilities for insurance companies, described in the Claude Academy course "Claude with Amazon Bedrock". Rather than sending inspectors to each property, a company gives Claude high-resolution satellite imagery and asks it to evaluate fire risks. The factors that can be analyzed include:

- dense, close-packed trees near the residence
- difficult access routes for emergency vehicles
- branches overhanging the residence
- overall tree density and spacing